A game studio generates character dialogue with Claude on Google Cloud's Agent Platform. Its platform engineer wants covered prompts and responses stored as encrypted copies in the studio's buckets, and has spent an afternoon hunting for a way to start on her own.

Setup of Enterprise Frontier Safeguards (EFS), which is in beta, begins with a conversation. The customer contacts its Anthropic account team, which provides both access and the setup guide. A studio without an account team contacts the Anthropic sales team at https://claude.com/contact-sales.

One detail belongs at the top of that message. If data retention or data sharing is on for any Claude model in the customer's projects, the team should be told first. The engineer therefore checks every Claude model across the studio's Google Cloud projects, notes where either setting is on, and opens her request with that.